**Our sync job watches each plugin's `updated_at` to spot changes. Will it notice when an admin removes a group's install setting?**

It won't. Removing an installation setting with the Claude Enterprise Plugins API (`DELETE /v1/organizations/plugins/{plugin_id}/installation_settings/{target}`) does not alter the plugin's `updated_at`, whether the target is `organization` or a group's `rbac_group_` ID. Setting one leaves that timestamp alone as well.

The removal is recorded on the Compliance API Activity Feed, so look there for a record of the change. To compare the current state instead, list the settings that an organization-owned plugin holds with `GET /v1/organizations/plugins/{plugin_id}/installation_settings`, which needs the `read:plugins` scope on your Enterprise Admin API key.